**Building an approval prompt for Claude's computer toolset. All I get for a click is a tool name and its input. Where's the screenshot?**

There isn't one. For a computer call in the beta Python and TypeScript SDK toolsets, `confirm` receives the tool and its input, and the screen isn't part of that. The tool's name is `context.member` (TypeScript: `ctx.member`) and its arguments are `context.input` (`ctx.input`). From a `left_click` and a point, you can't tell whether the click focuses a window or sends a message.

Decide which tools need approval from the applications Claude can reach on that desktop. To fail closed, auto-approve only `screenshot`, `zoom`, `cursor_position` and `wait`, and ask a person about every other tool.